A ski resort's snow-report writer runs on Claude Opus 4.5, and the developer has declared a code freeze from December through March so that nothing breaks in peak season. That freeze runs straight across the model's retirement date of January 22, 2027.

Claude Opus 4.5 has carried the status Deprecated since November 23, 2026. A deprecated model is still functional but no longer recommended, which explains why the morning reports keep arriving as usual. Retirement is the real deadline: any application that calls `claude-opus-4-5-20251101` or its alias `claude-opus-4-5` has to be on another model before January 22, 2027.

Anthropic's recommended replacement is Claude Opus 5.6, the current Opus model, and the Claude Opus 5.6 migration guide covers what changes when coming from Claude Opus 4.5. The developer should ship that migration ahead of the freeze or make an exception for it.